**Worked Exercise: Sorting the Evidence in the Lazy AI Case Study**

Anthropic's case study of Lazy AI, a platform for building web applications through conversational prompts, supports its account with figures, examples and stated beliefs. The exercise is to classify four items and note who asserts each one. Claude 3.5 Sonnet was the model that Lazy AI integrated.

**Item 1: 51%.**
This is a reported figure that expresses a change. With Claude 3.5 Sonnet, Lazy AI cut code generation that needed multiple rounds of fixes by 51%, according to the case study. It would be a mistake to restate this as 51% of code being correct, because the number measures a reduction.

**Item 2: 64%.**
Also a reported figure, this one expresses a level. The case study says that accuracy in generating syntactically correct JavaScript code rose to 64% after the integration. The measure concerns JavaScript specifically and syntax specifically.

**Item 3: WhatsApp reminder bots, AI image generators and custom search engines.**
These are examples. The case study lists them to show the variety of applications that were created on the platform.

**Item 4: Passion projects as the best way to learn.**
This is a company belief, voiced by Co-Founder & CEO Peter Szalontay. In his words, "We believe that the best way to learn is through fun passion projects. What we think of as fun or as a personal project can often lead to innovation, and many fun projects can turn into successful businesses." A summary should attribute this view to Szalontay and Lazy AI and keep his qualifiers "often" and "many."